**Q: We plan to swap in each new Claude model on release day without testing. An upgrade can't make things worse, can it?**

It can, so test first. Most of Anthropic's results were favorable: the upgrades it measured cost up to 40% less on typical workloads and up to 87% less per solved task on a coding benchmark. Latency was neutral. SWE-bench Pro and Terminal-Bench 3 showed no quality loss, and most upgrades gained. The exceptions matter, however. Two of the upgrades cost more in some tests, and Claude Fable 5.2 scored lower on one research benchmark. Run the new model on tasks drawn from your own traffic and compare cost per completed task before switching.